**Recovering from a bad edit**

An edit that Claude requests, such as a `str_replace` text swap or an `insert` of new lines, may turn out to be a mistake, and getting the earlier content back requires having saved it. The application that executes these commands should therefore copy a file ahead of any change, and should never let an important file be edited without doing so. This backup functionality is something developers add when implementing the Claude API's text editor tool.